A developer builds a visit-summary tool for clinics, and its Claude requests contain patient details. He hopes that storing retained prompts in his company's own Cloud Storage bucket will suit this traffic, since the company has signed a Business Associate Agreement (BAA) with its cloud provider.

Storing retained data that way is what Enterprise Frontier Safeguards (EFS) does on Claude models on Google Cloud (Google managed), in beta (Preview). It doesn't fit this product, though. EFS must not be used for traffic that includes protected health information (PHI), and a BAA with the cloud provider does not change that.

A second restriction applies to the organization as a whole. If a company has a BAA with Anthropic, EFS is not currently available for its organization on this platform.